When Claude won't pick up a skill by itself in Claude Code, you can run the skill yourself, provided it is user-invocable. Type a slash and the skill's name at the prompt; a skill at `.claude/skills/deploy/SKILL.md`, for instance, runs with:

```text
/deploy
```

An unrecognized command points to a different possibility, which is that Claude Code refused the name of the skill, so look into that. The general form of this direct invocation is written `/skill-name`.